A developer opening a new project may not yet know which Zoom surface suits it, while another may need OAuth, tokens, scopes or app credentials set up. Claude's Zoom plugin, partner-built and hosted in the anthropics/knowledge-work-plugins repository, separates these cases in the routing table of its `start` skill, which matches user goals to skills. The question of which surface to choose goes to `plan-zoom-product`, and the authentication and credential work goes to `setup-zoom-oauth`.